# Decision guide: which built-in Claude Code subagent fits the task?

Claude Code delegates to built-in subagents, assistants that work in their own context, when a task suits them. These questions show which of the four broad ones matches a job.

**Do you need to find or understand code without changing it?** That is Explore, a fast agent for file discovery, code search and codebase exploration. It has Bash and MCP tools, but Edit, Write, and NotebookEdit are excluded. Its findings stay out of the main conversation's context.

**Are you in plan mode, designing an implementation?** Claude can use Plan. It also gets Bash and MCP tools without Edit, Write, or NotebookEdit. Its model comes from the parent conversation unless you set `CLAUDE_CODE_SUBAGENT_MODEL` and force that model onto every subagent.

**Does the job mix exploring with modifying, need complex reasoning to interpret results, or involve several dependent steps?** The general-purpose subagent covers complex research, multi-step operations and code modifications. It has every tool available to subagents and uses the parent conversation's model by default.

**Does no specialized agent fit?** The catch-all `claude` agent also has every tool available to subagents. With no model of its own, it follows the subagent model order when Claude spawns it as a subagent. It is the default agent for a dispatched background session too, and the permission mode it starts in depends on how that session was started.

One caveat applies to Explore and Plan: both start without your CLAUDE.md files and without the git status snapshot, so that research stays fast and inexpensive.